# ChatPlace's Virale, AI Agent and MCP Connector Compared

ChatPlace, an AI growth platform for Instagram creators, built two products and a connector on Claude. Anthropic's case study describes a different job for each.

| | Virale | AI Agent |
|---|---|---|
| Role | Content agent, built with Claude Code | Handles Instagram direct messages (DMs) and comments in the creator's documented voice |
| Input | Live Instagram data in the creator's niche, language and country | Text, voice messages, images, videos and forwarded content |
| Work done | Niche research, script writing, cover image generation, chatbot creation, publication to Instagram | Lead qualification, re-engaging quiet conversations, booking meetings in Google Calendar, passing lead data into CRMs, processing payments |
| Effect | One conversation replaces five separate tools and several hours | The full sales loop closes without the creator needing to be online |

Virale begins by finding what is performing in the current week and then runs the production sequence in a single chat thread. It also has a memory, which accumulates real data from audience conversations, automation interactions and content performance. That lets it answer a question about audience pain points with a structured breakdown by audience segment, derived from actual subscriber interactions rather than templates. Its intelligence becomes more precise the longer the account stays connected.

AI Agent works on the sales side. When it qualifies a lead, it does so against the creator's actual products and pricing.

The third piece is an MCP connector, which lets Claude act directly inside Instagram. Through it, a creator can ask Claude to research their audience, build an automation or analyze content performance, and those actions execute on the live account.